`external_key_changed` is the HTTP 409 error code of Create Workspace (`POST /v1/organizations/workspaces`) in the Claude API. It reports that the external key, the customer-managed encryption key (CMEK) configuration referenced by `external_key_id`, changed while the request was validating it. The fix is to send the request again. The code is found in `error.details.error_code` of the response body.